**Troubleshooting: Claude API traffic seems to be hitting a limit**

*Symptom.* An application built on the Claude API worked at low volume, and you suspect a usage limit now that traffic has grown.

*Which limit could it be?* The API applies rate limits as well as spend limits, both intended to guard against misuse and to manage capacity. Rate limits concern how fast you send traffic. Spend limits concern how much you spend in a month. Trouble that appears during bursts of activity makes the rate limits the first thing to check.

*Check both rate dimensions.* Rate limits cap requests per minute (RPM) and also tokens per minute (TPM). Many small calls press on RPM, while a few very large prompts press on TPM, so a low request count does not rule out rate limiting. The caps are set by usage tier, the level your organization is on. See your actual values in the Claude Console at `https://platform.claude.com/spending/rate-limits`.

*Know the mechanism.* Rate limiting on the Claude API uses the token bucket algorithm. The Rate limits page at `https://platform.claude.com/docs/en/api/rate-limits` explains it in detail, along with the tiers.

*Fixes.* Measure prompt size before sending with the Token Counting API (`POST /v1/messages/count_tokens`), which helps manage costs and rate limits. If the workload really needs more room, follow "Requesting higher limits" in the documentation to ask for an increase.